Suppose a curl or httpx script calls the Claude API with an API key in `x-api-key`, and it must move to an OAuth token from an `ant` CLI login. Pasting the token where the key used to be is the wrong conversion, since the two credential types use different headers. The line itself has to be rewritten so the token is sent under `Authorization: Bearer`.